An editor who trains staff writers knows exactly what her internal guide should say, yet months pass without it existing, because putting it somewhere tidy and employee-only needs help she doesn't have. Tim B., Principal AI Technical Specialist at HubSpot, described the same obstacle in Anthropic's Q&A on Claude Cowork, the product that gives Claude access to local files and lets it complete tasks autonomously. "Before Cowork, the content wasn't hard, the infrastructure was," Tim B. said. At HubSpot, by this account, building something polished and gated for non-technical writers meant one of three things: filing requests, learning new tools, or producing something that looked DIY. Tim B. instead built an internal AI enablement hub for the blog team as a Claude artifact on HubSpot's enterprise plan, gated to HubSpot by default.